**Scheduled deployments and revoked access on Claude Models on Google Cloud (Anthropic managed)**

Scheduled deployments are a beta feature of Claude Managed Agents, available through Claude Models on Google Cloud (Anthropic managed), the Claude API that Anthropic runs for Google Cloud projects. A deployment's access is checked when it is created. The deployment doesn't re-check its creator's access on each scheduled run, so it keeps running after that access is revoked. To stop the deployment, pause it, update it or archive it.